**Matching values to variables by their shape**

The form of each value tells you where it belongs in an EKS Pod spec for Claude API Workload Identity Federation. An ID beginning `fdrl_` goes in `ANTHROPIC_FEDERATION_RULE_ID`, one beginning `svac_` in `ANTHROPIC_SERVICE_ACCOUNT_ID`, and the UUID in `ANTHROPIC_ORGANIZATION_ID`. A `wrkspc_` ID goes in `ANTHROPIC_WORKSPACE_ID`, which cannot be left out if the federation rule covers multiple workspaces. The projected token's location, `/var/run/secrets/anthropic.com/token`, is the value of `ANTHROPIC_IDENTITY_TOKEN_FILE`.